**Where do I see why an agent was flagged?**

*Claude Managed Agents, self-hosted. Got a risk detection email about an agent. Where are the details?*

There are two ways in. The email has a **Review flagged agent** link, and clicking it opens the findings. If you don't have the email handy, go to the **Risk detection** page and select the risk there.

Either route shows the findings for that agent, grouped by session, so you can tell which session each finding came from. Expand a finding to read what the agent did, the evidence from the transcript, and the recommended fix.